Twice a year, the operations lead at a music-streaming startup lists every beta service that the infrastructure relies on. The newest item to review is a set of containers that lets employees search the private catalog server from claude.ai.

Those containers are the stack for an MCP tunnel in Claude Enterprise, which connects a private Model Context Protocol (MCP) server to Claude, and one part belongs on the list. The setup component, `setup`, creates the server certificate for the proxy, `mcp-proxy`, along with the certificate authority (CA) that signs it. It adds that CA to the tunnel with a setup token so that Anthropic can verify the certificate, and scheduled runs handle renewal.

`setup` relies on the tunnel certificate API, and that API is in beta. The exception is an install that uses your own certificates, where the component doesn't use that API.